How much of a tool conversation the code needs to see decides which method to call on the Go SDK's tool runner for the Claude API, a beta helper that loops over tool calls automatically. When only Claude's final answer matters, the one-shot call is `RunToCompletion()`. A program that processes every message along the way ranges over the iterator `All()`. Code that wants to move forward one step at a time calls `NextMessage()`.